**Finding the cited text in a Go response**

After sending retrieved passages to the Claude API as `search_result` blocks, a Go program needs to find out what Claude cited. That information travels with the text blocks of the reply. With the Anthropic Go SDK, the program walks the response content, picks out each `anthropic.TextBlock` through `AsAny()`, and reads the cited text from that block's `Citations` field.

```go
for _, block := range response.Content {
    if tb, ok := block.AsAny().(anthropic.TextBlock); ok {
        fmt.Println(tb.Citations)
    }
}
```